**Prompt injection and third-party connectors in Claude**

Prompt injection is one of the risks that users of third-party connectors in Claude should stay aware of. Claude has built-in protections, but users are still advised to keep the risk in mind. The advice covers any connector built by someone other than Anthropic, regardless of whether its label is Verified, Community or Custom.